# Generating PKCE Values on Android in Kotlin

PKCE (Proof Key for Code Exchange) is a security extension to OAuth 2.0 for public clients, such as mobile apps, that cannot securely store a client secret. It follows RFC 7636, available at https://datatracker.ietf.org/doc/html/rfc7636. The Zoom plugin, a partner-built plugin in Anthropic's knowledge-work-plugins GitHub repository, has a PKCE guide in its OAuth skill, and that guide includes an Android implementation in Kotlin.

A PKCE flow depends on two values. The code verifier is a random string that the app holds until the token exchange, and the code challenge is a hash of that string. The Kotlin function `generatePKCE()` produces both:

```kotlin
import java.security.MessageDigest
import java.security.SecureRandom
import android.util.Base64

fun generatePKCE(): Pair<String, String> {
    // Generate random verifier
    val bytes = ByteArray(32)
    SecureRandom().nextBytes(bytes)
    val verifier = Base64.encodeToString(bytes, 
        Base64.URL_SAFE or Base64.NO_WRAP or Base64.NO_PADDING)
    
    // Create SHA256 challenge
    val digest = MessageDigest.getInstance("SHA-256")
    val hash = digest.digest(verifier.toByteArray())
    val challenge = Base64.encodeToString(hash,
        Base64.URL_SAFE or Base64.NO_WRAP or Base64.NO_PADDING)
    
    return Pair(verifier, challenge)
}
```

First, `java.security.SecureRandom` fills an array of 32 bytes, and `android.util.Base64` encodes those bytes into the verifier string. Next, the function hashes the bytes of that string with SHA-256 and encodes the digest with the same three flags: `URL_SAFE`, `NO_WRAP` and `NO_PADDING`. The caller receives a `Pair<String, String>` with the verifier first and the challenge second.

The original verifier is needed again when the authorization code is exchanged for tokens, so the app has to keep it. On Android the guide saves it in EncryptedSharedPreferences under the key `pkce_verifier`:

```kotlin
val encryptedPrefs = EncryptedSharedPreferences.create(...)
encryptedPrefs.edit().putString("pkce_verifier", verifier).apply()
```